**MCP features that are still specified but scheduled to go**

Some features of the Model Context Protocol (MCP) can sit in an in-between position: the specification still includes them, yet their removal is planned. MCP's feature lifecycle and deprecation policy governs this situation and marks such a feature as Deprecated. The label should not be read as meaning that the feature is already gone. A separate state, Removed, may follow in a future revision once the feature has become eligible for removal.